**Updates install, but the running Claude Code version doesn't change**

Suppose Claude Code on macOS or Linux keeps downloading new releases into `~/.local/share/claude/versions/`, yet each session opens the same older build. A custom launcher explains this behavior. On a native installation, the installer normally keeps `~/.local/bin/claude` as a symlink into that versions folder. Once a user-written script takes its place, the script survives auto-updates and `claude update` untouched, so the script alone decides which installed version starts.